**Telling the server that company sign-in is supported**

Priya maintains an internal chat assistant that connects to Model Context Protocol (MCP) servers. Her company wants access to those servers governed by its identity provider (IdP), and she needs her app to announce that it can work that way.

The MCP Enterprise-Managed Authorization extension fits, because it lets an organization control MCP server access centrally through its IdP. A supporting MCP client must declare the extension in its per-request capabilities. The identifier goes inside `extensions`, under `params._meta["io.modelcontextprotocol/clientCapabilities"]`, with an empty object as its value:

```json
{
  "jsonrpc": "2.0",
  "id": 1,
  "method": "...",
  "params": {
    "_meta": {
      "io.modelcontextprotocol/clientCapabilities": {
        "extensions": {
          "io.modelcontextprotocol/enterprise-managed-authorization": {}
        }
      }
    }
  }
}
```

MCP extensions are opt-in and never active by default, so Priya has to add this declaration herself.